**Troubleshooting: browser calls and beta calls during local development with the Anthropic TypeScript SDK**

*Symptom: the SDK doesn't work in a test page opened in a browser.*
Web browsers are a disabled runtime by default in `@anthropic-ai/sdk`. Enable them by setting the client option `dangerouslyAllowBrowser` to `true`. For development or debugging in a browser on your own computer, the credential should be a Developer API key limited to one workspace that holds no production data. Choose a short key expiration while you create that key.

*Symptom: the option is `true`, yet requests return a 401 error.*
Check the organization and workspace settings. Some of them block browser requests regardless of the client option, and zero data retention (ZDR) is one example.

*Symptom: a beta feature isn't enabled on a message request.*
Beta features are early versions, released for feedback and testing before general release, and each must be requested explicitly. Confirm two things. First, the call should use the client's `beta` property, where most beta API features are found. Second, the `betas` field must contain the feature's beta header value. For the context editing beta, compare your request with this one:

```typescript
const client = new Anthropic();
const response = await client.beta.messages.create({
  model: "claude-opus-5-6",
  max_tokens: 1024,
  messages: [{ role: "user", content: "Hello, Claude" }],
  betas: ["context-management-2025-06-27"]
});
```

The method is `client.beta.messages.create`, and the value is `context-management-2025-06-27`.